**Worked example: a dark Claude button with 21-pixel text**

A developer wants a larger, dark "Continue with Claude" sign-in button for Claude Platform OAuth, which is in beta. The page's root font size is 16 pixels, so the default `font-size: 0.875rem` in the `.claude-button` rule gives 14-pixel text. Setting that line to `1.3125rem` gives 21 pixels, 1.5 times the default.

| Part | 14-pixel text (default) | 21-pixel text |
| --- | --- | --- |
| Height | 40 pixels | 60 pixels |
| Padding above and below | 8 pixels | 12 pixels |
| Padding at the sides | 12 pixels | 18 pixels |
| Corner radius | 8 pixels | 12 pixels |
| Logo | 20 by 20 pixels | 30 by 30 pixels |
| Gap from logo to words | 10 pixels | 15 pixels |
| Border | 1 pixel | 1 pixel |

The border stays put because it and the focus outline are the only sizes that don't scale with the font. The text keeps weight 500 and the system's sans-serif font.

Going dark swaps the palette. The light button's `#FFFFFF` background becomes `#141413`, and its `#141413` text becomes `#FAF9F5`. The border moves from `#87867F` to `#73726C`, and the hover background from `#F5F4ED` to `#262624`.

The focus outline, applied through `:focus-visible`, is still 2 pixels wide and 2 pixels out from the button, with a 2-pixel ring around the button. The outline takes the text color and the ring takes the fill color, so on this dark button they are `#FAF9F5` and `#141413` respectively.